# How to smoke-test a new Compliance API key and know what each probe costs

After issuing a key for Claude Platform's Compliance API, you may want to probe a few endpoints while production jobs draw on the same shared request limit. Here is how each outcome affects quota.

**1. Confirm that the key authenticates.** The API accepts a Compliance Access Key or an Admin API key. If the key is missing, unrecognized, or is a Claude API key, the request is turned away before the rate limiter and nothing is deducted.

**2. Confirm scopes.** A valid key that lacks an endpoint's required scope receives a 403, and one quota unit is consumed before that response. Avoid looping on it: ten such probes take ten requests from the budget that production uses.

**3. Treat Security posture separately.** This endpoint reverses the order and checks the scope ahead of the rate limit, so its missing-scope 403 is free.

**4. Choose the test organization carefully.** Security posture has a lower limit of its own, keyed to your parent organization. A 404 is charged to that limit and to the shared one in three cases:

- Security posture isn't available to the requested organization.
- The Security posture page has been turned off for that organization.
- The endpoint doesn't serve that organization.

**5. Stop at the first 429 there.** A request reaches the endpoint's own limit only after passing the shared limit, so a refusal by the lower limit still costs one shared request. Wait the seconds in `retry-after` before trying again.

**6. Read the headers in context.** On Security posture, `anthropic-ratelimit-requests-*` describes the limit that refused the call, or otherwise the one with fewer requests left.